**Building the payload for mid-session system text**

Each piece of system-level text that you add to a Claude Managed Agents (beta) session is a text item with `"type": "text"` and a `text` string. Collect between 1 and 1,000 such items in a list, then send the list from the Python SDK:

```python
items = [{"type": "text", "text": "The user's current timezone is America/New_York."}]

client.beta.sessions.events.send(
    session.id,
    events=[{"type": "system.message", "content": items}],
)
```

That list is the event's `content` field, named `Content` in Go and C#. The event type that wraps it is `system.message`, and the session's model must support it.